Nadia has just taken over IT administration at a logistics company, and nobody can tell her which Slack workspaces have Claude Tag set up. She started by messaging department heads one at a time.

The Claude API answers this in one call. The beta List Slack Workspaces endpoint, `GET /v1/organizations/claude_tag/slack_workspaces`, returns the set-up Slack workspaces that her organization owns. Results are ordered newest first by `created_at`, so the most recently set-up workspace is at the top. The endpoint accepts two optional headers, `anthropic-version` and `anthropic-beta`.

```bash
curl https://api.anthropic.com/v1/organizations/claude_tag/slack_workspaces \
    -H 'anthropic-version: 2026-10-21' \
    -H 'anthropic-beta: experimental-claude-tag-2026-10-21' \
    -H "Authorization: Bearer $ANTHROPIC_API_KEY"
```

The list covers only workspaces that have been set up.